**Our security lead believes plugins that employees build for themselves are invisible to admin tooling. Is that true for the API listing?**

No. In the Plugins API, `GET /v1/organizations/plugins` returns plugins from two places: the organization's marketplaces and members' personal marketplaces. Each plugin's `owner` field tells them apart. It reads `{"type": "organization"}` for an organization-owned plugin and `{"type": "user", "user_id": "user_..."}` for one in a member's personal marketplace. Results are ordered by `created_at` descending, so the most recently created plugins come first.

The call needs an Enterprise Admin API key with the `read:plugins` scope. The Plugins API is available to Claude Enterprise organizations only. Claude Platform (Claude Console) organizations and organizations with HIPAA readiness enabled cannot use it.